**Tuning by guesswork**

Amara adjusts her Claude API agent's context settings, runs it once and judges by feel. A test harness serves her better for tuning compaction (summarizing history), tool-result clearing (dropping re-fetchable output) and the memory tool (cross-session notes). She runs the agent under a handful of configs, plots token trajectories side by side, and measures what matters: task quality, latency, token spend.

The Claude Cookbook's example Python agent loop, `run_research_session`, returns `token_trajectory`, `events` and `tool_counts` for this purpose. Here `combo_run` holds one run:

```python
peak = max(t for _, t in combo_run.token_trajectory)
reads = combo_run.tool_counts.get("read_file", 0)
for ev in combo_run.events:
    if ev["kind"] == "compaction":
        print(ev["turn"], ev["summary"])
```

On the plot, clearing appears as a step-down on the turn where results were removed. Compaction produces a larger drop, since its summary replaces whole turns.